A developer who has built an AI security server to return allow or deny verdicts on Claude prompts may still be unable to connect it. The configuration step in claude.ai calls for the `organization:manage` permission, which no role holds apart from Owner and Primary owner. The organization itself must also be a Claude Enterprise organization, since no other kind has the feature. Both requirements gate Inference hooks.